**The Cowork progress panel**

The progress panel in Cowork shows what Claude is working on. It displays which files Claude is reading and what it is doing at each step of the task. If something there looks off, you can steer the work while it is still in progress, for example partway through onboarding a batch of vendors.